Admins who want a record of how Claude Cowork is being used, and of its tool activity, can send that information to a backend their organization already operates. Datadog and Splunk are the two destinations Anthropic names in its guide "Deploying Claude across your organization," and any other backend the company runs is also an option. The feature that makes this export possible is Claude Cowork's OpenTelemetry support.